Tracking a subagent's work in the Claude Agent SDK for TypeScript involves three moments. Registration of a subagent task is signaled by the `task_started` system message, introduced in version 0.2.45. Real-time progress of a background agent, including cumulative usage metrics, tool counts and duration, arrives in `task_progress` events, introduced in 0.2.51. Matching a completed task to the tool call that launched it relies on a field that 0.2.47 placed on `task_notification` events, named `tool_use_id`.